**The tool that is not yet compared**

Plain tools count toward the validity of earlier thinking on the Claude API: adding, removing or editing one invalidates the thinking blocks that a model such as Claude Fable 5.1 produced before the change. One kind of tool stays out of that comparison for as long as nothing has referenced it. After a reference, it is no longer excluded from the preserved-thinking prefix check, the test for changed prior content. The setting that gives a tool this status is `defer_loading: true`.